**Q: A long Claude response got cut off at a limit. Can I pick it up from where it stopped with the TypeScript SDK, or do I have to start over?**

You can continue it. Version 1.25.0 of the Anthropic TypeScript SDK, released on 2026-12-22, added API support for resumption, which means carrying on a response that stopped at a limit. Two steps are needed: send the `resumption-2026-10-08` beta and enable `resumption`.

Server timeouts arrived alongside it in that release. The `server_timeout_minutes` parameter sets how long the server works on a request. One change deserves a check when you upgrade: `stop_details` became a union in the beta types, so confirm its type before you read a refusal's fields from it.